# How to read a failed Claude Enterprise sign-out response, field by field

When the beta Admin API endpoint `POST /v1/organizations/users/{user_id}/sign_out` rejects a request from a Claude Enterprise organization, the error follows the standard Claude API shape:

```json
{
  "type": "error",
  "error": {
    "type": "invalid_request_error",
    "message": "...",
    "details": {
      "error_code": "cannot_sign_out_primary_owner"
    }
  },
  "request_id": "req_018EeWyXxfu5pfWkrYcMdjWG"
}
```

**1. Start with the HTTP status.** It separates four kinds of failure.

- Key problems: 401 means the key is missing, invalid, or deleted, or was created for a parent organization and isn't bound to one organization. A 403 means the key lacks the `write:members` scope.
- Wrong target: 404 means your organization has no member with that ID.
- Temporary conditions: 429 and 503.
- Rejected requests: 400.

**2. On a 400, read `error.details.error_code`.** The value `cannot_sign_out_primary_owner`, shown above with the type `invalid_request_error`, means the member is the organization's primary owner. The value `organization_not_enrolled_in_beta` means the endpoint isn't available to your organization.

**3. For other 400s, check the message and the path.** If the request left out the `anthropic-beta` value `admin-user-sign-out-2026-10-08`, the message names it. The SDK and the CLI send that header for you, but a raw HTTP request has to include it. The other cause is an `id` in the path that doesn't start with `user_`.

**4. On a 429, read the `retry-after` header.** It says when to retry. The organization is over the rate limit that Admin API endpoints share, and sign-out has no separate limit.

**5. On a 503, send the request again.** A service that the request needs is temporarily unavailable. Anything already ended stays ended, and the next request ends the rest.